Autocomplete turns up nothing. A developer at a wedding-invitation shop wants last month's Claude consumption and spending in a finance spreadsheet, and she has searched the Claude Platform SDK in her project for a method that calls `usage_report` or `cost_report`. She suspects an outdated package and is about to upgrade it.

An upgrade is beside the point. Those two endpoints are Claude Platform's legacy Usage & Cost Reports, and the SDKs do not include them. They are curl-only, so her spreadsheet job has to make the requests with `curl`.

Since the reports are legacy, she should also look at the Usage and Cost Analytics API, which uses a beta header. Its page, `https://platform.claude.com/docs/en/manage-claude/usage-cost-analytics-api.md`, has a migration table from the legacy reports.